# Decision guide: availability or approval for `bash`, `edit` and `glob`

`anthropic_beta_bedrock_agent` is the resource for a Managed Agents agent on Amazon Bedrock in the Anthropic Terraform provider (`anthropics/anthropic`), which is in public beta. Under `tools.agent_toolset_20260401.configs`, the list of per-tool overrides, the `bash`, `edit` and `glob` blocks each have two optional settings. They answer different questions.

**Should Claude have the tool at all?** Use `enabled`, a Boolean. It sets whether the tool is enabled and available to Claude. The toolset also has `default_config`, its default configuration for all of its tools, and a tool's own `enabled` value takes precedence over it.

**Should a call go ahead without confirmation?** Use `permission_policy`. This attribute governs whether the tool's calls are approved automatically or require confirmation. It contains three optional blocks, named `always_allow`, `always_ask` and `auto`. For `bash` and `edit`, the schema lists nothing nested within any of the three, so the block's name carries the choice.

| Question | Attribute | What to supply |
|---|---|---|
| Is the tool available to Claude? | `enabled` | `true` or `false` |
| Are calls auto-approved or confirmed? | `permission_policy` | `always_allow`, `always_ask` or `auto` |

Both settings can sit in the same tool block. Here `edit` is available under the `always_ask` policy, and `glob` is switched off:

```terraform
tools = [{
  agent_toolset_20260401 = {
    configs = [
      { edit = { enabled = true, permission_policy = { always_ask = {} } } },
      { glob = { enabled = false } },
    ]
  }
}]
```